**Memory entry in the Claude Code VS Code command menu**

**Memory** is an entry in the command menu that appears when you type `/` in the Claude Code VS Code extension's prompt box. With extension v2.1.274 or later, it turns auto memory on or off. With v2.1.275 or later, it also lets you read, edit or delete saved memories, as long as auto memory is on.